**`bucket_width` and `limit` in the Claude Enterprise cost report**

`bucket_width` chooses the time granularity of `GET /v1/organizations/analytics/cost_report`, the Claude API's legacy cost report for Claude Enterprise organizations (scope `read:analytics`). It accepts `1d`, which is the default, `1h` or `1m`. The `limit` parameter, with a minimum of 1, sets the maximum number of time buckets per page, and its bounds depend on the width: `1d` defaults to 7 with a max of 31, `1h` defaults to 24 with a max of 168, and `1m` defaults to 60 with a max of 256.

```
GET /v1/organizations/analytics/cost_report?starting_at=2026-03-01T00:00:00Z&bucket_width=1h&limit=168
```